The `acceptEdits` permission mode of the Claude Agent SDK approves many file operations automatically, but Claude Code withholds that approval in four situations:

- Claude works on a path outside both the working directory and any directories you added.
- Claude writes to a protected path.
- Claude uses `rm` or `rmdir` to remove a path that Claude Code recognizes as a critical path.
- Claude runs `touch` with, for example, an option, a glob, or a prefix such as `timeout 5` or `LANG=C`.